A museum contractor has an agent that tests touchscreen exhibits by viewing the screen and clicking through menus. It ran without trouble on Claude Fable 5.2 through Amazon Bedrock. When a colleague pointed the same setup at the Claude API, the first request failed with a 400.

Operating a screen this way is computer use, and the agent declared the earlier tool version, `computer_20251124`. Claude Fable 5.2 rejects that version with a 400 on every platform except Amazon Bedrock, which explains why the problem stayed hidden until the move.

Computer use on Claude Fable 5.2 should be built on `computer_toolset_20260801`, so the contractor replaces the older tool with that toolset. The Bedrock exception is specific to the model: Claude Opus 5.6 has no `computer_20251124` support even on Amazon Bedrock.